**Where an MCP task's question can't be answered**

An MCP task is a long job that a Model Context Protocol server runs itself, and it can ask you a question. You can't answer in the **Cowork** option, in Claude Code's cloud scheduled tasks, or in recurring work that you schedule from a chat or from Cowork. If Claude reports there, or in any other session or chat, that the question cancelled the task, start the MCP task again from an interactive terminal session.